**`email_verified`: `true` or missing**

`email_verified` has two states in an ID token from signing in with Claude, a Beta Service: `true` or absent. It is never `false`, it needs the `email` scope, and at sign-in an absent claim means the address should be treated as unverified. It is `true` when the person signed in to Claude with Google and Google reports the address as verified, with their organization's single sign-on (SSO) and the address is on one of the organization's verified domains, or with a sign-in link or code that Anthropic emailed to the address.